**Q: I'm new to the Zoom Meeting SDK on Windows. How do I get my own functions to run as a meeting progresses, using the Zoom plugin's template?**

Pass them to the constructor of `MeetingServiceEventListener`. In the Windows Meeting SDK reference of the partner-built Zoom plugin, found in Anthropic's knowledge-work-plugins repository, that C++ template accepts three function-pointer callbacks named `onJoined`, `onEnded` and `onInMeeting`. A function pointer here is the address of a function that takes no arguments and returns nothing. The class stores the three pointers and dispatches them from `onMeetingStatusChanged(MeetingStatus status, int iResult)`, depending on the status.

```cpp
MeetingServiceEventListener::MeetingServiceEventListener(
    void (*onJoined)(),
    void (*onEnded)(), 
    void (*onInMeeting)()
) : onMeetingJoined(onJoined), 
    onMeetingEnded(onEnded),
    onInMeetingCallback(onInMeeting) {}
```